**Q: We're still on Claude Opus 4.7 with heavy prompt caching. How would the rates change on Opus 5 or the newer Opus releases?**

Switching to Claude Opus 5 changes nothing: Opus 5, 4.8, 4.7, 4.6 and 4.5 all charge $5 for base input, $6.25 for 5-minute cache writes, $10 for 1-hour cache writes, $0.50 for cache hits and $25 for output, per million tokens. The drop arrives with Claude Opus 5.5 and Opus 5.6, which cost $4 for base input, $5 for 5-minute writes, $8 for 1-hour writes, $0.20 for hits and $20 for output. For a workload that mostly reads cached prefixes, the fall from $0.50 to $0.20 per hit MTok is the largest proportional change.